The Console's session viewer can be opened for a Claude Managed Agents session from the ant CLI, and in that case it is served locally. The route runs through `ant beta:sessions connect`, a command introduced in ant CLI version 1.32.0 for following a session live. Adding the `--web` flag to that command brings up the viewer:

```
ant beta:sessions connect --web
```